Jonas signed in to his company's Claude apps gateway from the Claude Code CLI this morning. When he opens Claude Desktop after lunch, it asks him to sign in again, and he suspects something is misconfigured.

This is the expected behavior. A developer who uses both the CLI and Claude Desktop signs in to each separately. Claude Desktop takes Jonas through the gateway's identity provider with the same browser SSO step that he completed for the CLI, and then fetches its configuration from the gateway. His model access follows the same per-group rules as in the CLI, so his identity provider group governs which models he can use in both places.

Claude Desktop's connection depends on the `bootstrapUrl` key in its managed configuration, a `desktop` key in the user's policy, and Claude Code v2.1.203 or later on the gateway server.